**Q: We keep seeing a pattern in one payer's claims that needs a judgment call, so SQL won't do it. My understanding is that the fraud-detection skill can pick up something like that without anyone changing code. Have I got that right?**

You have. The fraud-detection skill in anthropics/healthcare handles this with an adjudicate-time check, which is meant for a pattern that needs judgment but recurs enough to codify. A check is a markdown file stored in this directory:

```
$CLAUDE_HEALTHCARE_DATA/fraud-detection/checks/
```

The skill's adjudicate and synthesize prompts read that directory. Because the prompts pick the files up from there, checks accumulate per payer without code changes. A deterministic detector, the skill's other proposal type, is a `scripts/dNN-*.js` stub instead.